**Q: Our finance lead thinks the Claude Marketplace lets us spend our whole Anthropic commitment on third-party tools instead. Is that how it works?**

Not the whole commitment. The Claude Marketplace, which features Claude-powered tools for enterprise customers, lets an organization use some of its existing Anthropic commitment to purchase solutions from Anthropic's customers. The word that matters is "some": part of the committed spend can go toward these solutions. Your finance lead is right about the direction, though. Anthropic states two aims for the arrangement, which are simplifying procurement and consolidating AI spend. Your Anthropic account team is the place to go when you want to begin using the commitment this way.